# Reference card: what a `tool_result` says about its call in Claude async tools

On the Claude Messages API, async tools (Claude Opus 4.8 and newer, no beta header of their own) let a call to a custom tool stay open while its work runs. The API learns a call's state only from the conversation, and the fields below carry that state.

| The block has | The call |
| --- | --- |
| `status: "running"` | is still in progress and accepts more results |
| `status: "completed"` | has ended |
| `status: "failed"` | has ended with an error |
| neither `status` nor `is_error` | has ended, same as `completed` |
| `is_error: true` | has ended with an error, same as `failed` |

**Field rules.** One block can't carry both `status` and `is_error`, even `is_error: false`. A `failed` result needs non-empty text as its `content`. In batch processing a `tool_result` can't have `status` at all.

**Opening an async call.** Make the call's first result a running result, meaning a block with `status: "running"`. Any other tool calls from the same response get their results in that same message. A first result without `status` is final regardless of what its `content` says, and the call then accepts no late results (results sent afterward for the same call).

**Requirement on `tools`.** Any request whose `messages` include a running result or a late result must declare the wait tool, the `wait_20261101` entry that lets Claude wait for a result. The rule depends on what the history contains, so it still holds after every call has reached `completed` or `failed`. A call whose first result is already `completed` or `failed` doesn't need the wait tool.